**Confirming a member removal or showing a role label after the upgrade**

Consider an admin console that removes someone from an RBAC group, logs which group it was, and shows role labels. On Claude API version `2026-10-21`, the Admin API reports the group as `rbac_group_id` when members are listed, added or removed; `group_id` is absent. The role label from list and retrieve calls is `display_name`, formerly `name`. A group's roles, returned on create, list, retrieve and update, are in `role_ids`, which replaced `roles`.